**I assume that with the `docx` library, bullet points inside a table cell are made the same way as bullets in the body text. Is that right?**

Yes. A paragraph becomes a list item by pointing to an entry in the Document's `numbering` config, giving that entry's `reference` name and a `level`:

```javascript
new Paragraph({ numbering: { reference: "bullet-list", level: 0 },
  children: [new TextRun("First bullet point")] })
```

That pattern works equally for paragraphs placed in the `children` of a `TableCell`. The docx skill tutorial (docx-js.md) in the resume-generator demo of anthropics/claude-agent-sdk-demos shows it in its table example, where one cell holds two such paragraphs, "First bullet point" and "Second bullet point", both using the `"bullet-list"` reference. The result is bullet points within the table.